The workspace for a furniture mover's route-briefing assistant was cleared to use the company's own bucket weeks ago. So the engineer is puzzled when linking the bucket fails with yet another word about approval.

Reading the exact code settles it. The Admin API attach request for External Storage, the customer-owned storage of Enterprise Frontier Safeguards (EFS, in beta), has two similar-looking codes for two different approvals. `grant_required` means that Anthropic's approval of customer-owned storage doesn't cover the workspace. `approval_required` is separate: it concerns Anthropic's approval to turn off Anthropic Human Review in EFS.

His response says `approval_required`, so asking again for storage approval would address the wrong thing. What he has to obtain is Anthropic's approval to turn off Anthropic Human Review, which is covered in setting up Enterprise Frontier Safeguards on Claude Platform.